# Decision guide: which limit to set for background work in `claude -p`

Claude Code's non-interactive mode, `claude -p`, has several limits that affect how long background work survives. Choose by situation.

**Background work needs more or less than 10 minutes after Claude's latest turn.** Set `CLAUDE_CODE_PRINT_BG_WAIT_CEILING_MS`, measured in milliseconds. Left alone, the cap is 10 minutes from Claude's most recent turn, after which Claude Code stops the work and discards partial results. A running background command from the main conversation or a pending self-paced `/loop` wakeup lets work continue past it.

**No waiting cap should apply.** Set the same variable to `0`.

**Claude runs a self-paced `/loop`, and other work should stay bounded.** Under the default `--input-format text`, the run waits for every wakeup that Claude schedules until the loop ends, regardless of the 10-minute cap. Setting the variable explicitly caps the other background work while a wakeup is pending:

```bash
CLAUDE_CODE_PRINT_BG_WAIT_CEILING_MS=600000 claude -p "<prompt>"
```

**A subagent runs a long command.** Use `BASH_DEFAULT_TIMEOUT_MS`. At its timeout the command moves to the background, and the run can exit with code 0 while it is still going. Pick a value above the command's run time, such as five minutes:

```bash
BASH_DEFAULT_TIMEOUT_MS=300000 claude -p "<prompt>"
```

For a background subagent whose command lasts more than 10 minutes, raise `CLAUDE_CODE_PRINT_BG_WAIT_CEILING_MS` too.

**Spending needs a ceiling.** Pass `--max-budget-usd`. Once the run reaches that cap, Claude Code stops whatever background work remains instead of waiting for it, so a longer waiting cap doesn't keep that work alive.